**I coordinate a handful of subject matter experts on every proposal. My understanding is that the Loopio plugin in Claude can help me manage who is working on what. True?**

That matches how the plugin is described. Loopio's Claude Marketplace listing has a feature called "SME Collaboration," where SME stands for subject matter expert. It says the plugin lets you browse your Loopio projects, review the questions and entries inside them, and coordinate workloads across your team, all through Claude. Loopio is an AI-powered RFP and proposal response platform, and among the plugin's tools are `list_projects` and `list_project_entries`. Your organization needs an active Loopio subscription to use it.